Six named skills make up claude-tag-oncall, Anthropic's oncall plugin for Claude Tag (@Claude in Slack). `oncall-init` handles oncall setup, and `incident-init` handles incident setup. `incident-investigate` covers investigation and also includes alerts monitoring and ticket triage. `incident-sitrep` posts status updates, `incident-postmortem` writes postmortems, and `oncall-handoff` runs the handoff when the rotation changes.